To continue a multi-agent proof attempt that stopped partway, a Claude Code user repeats the line that started it, working from the same directory. That resume rule belongs to the siege skill of the math-proof plugin. The repeated line has the ordinary invocation form, in which any NAME=value settings precede a problem statement or the path of a file that holds one:

```
/math-proof:siege [NAME=value …] <problem statement, or the path of a file holding it>
```